Kwame's Model Context Protocol (MCP) server triages bug reports with the client's model. His code assumes each reply holds exactly one piece of content, and it crashed when a reply came back as a list with two tool requests.

SEP-1577, an MCP proposal created on 2025-09-30, explains the list. It made `CreateMessageResult.content` and `SamplingMessage.content` accept either a single content block or an array of content blocks. The `result.content` change is backwards incompatible, but it is required to support parallel tool calls. The `SamplingMessage.content` change makes writing a tool loop more natural.

Kwame's handler for `sampling/createMessage` results has to accept both forms, for example in TypeScript:

```typescript
const blocks = Array.isArray(result.content)
  ? result.content
  : [result.content];
```

Protocol changes made after SEP-1577 was finalized are covered in the current MCP specification and its changelog.